The ChEMBL connector links Claude to the most recent version of ChEMBL, an open-access drug discovery database maintained by the European Bioinformatics Institute (EMBL-EBI). The database holds over 2 million bioactive compounds and 15+ million activity measurements, with data drawn from 76,000+ scientific publications. That scale makes it a resource for computational drug discovery, target identification, and pharmaceutical research carried out with Claude.